A newly promoted shift lead at a bottling plant has ten minutes before her first meeting with the other managers and doesn't know any command for pulling up yesterday's numbers. She doesn't need one. The Claude for Manufacturing plugin's README says users describe what they need and the right skill picks it up.

The `daily-production-report` skill, which produces the morning production report, is meant for requests such as these:

- "morning report"
- "production report"
- "how did we do yesterday"
- "what's our OEE" (overall equipment effectiveness)
- "downtime report"
- "what's late"
- "what do I take into the production meeting"

The last phrase fits her situation exactly. The skill covers output against plan, OEE, ranked downtime and the exceptions that need a decision that day.